**`VideoClient` participant info and host controls**

`VideoClient`, the root singleton of the Zoom Video SDK for Web, has eight participant info methods and six host controls in the Zoom plugin's "Singleton Hierarchy: Navigation Guide". Two of the info methods, `getUser` and `getSessionHost`, can return `undefined` in place of a `Participant`. The host controls each return `ExecutedResult`, and the `userId` argument of `changeName` is optional.

```
getAllUser()          → Participant[]
getCurrentUserInfo()  → Participant
getUser(userId)       → Participant | undefined
getSessionHost()      → Participant | undefined
getSessionInfo()      → SessionInfo
isHost(), isManager(), isOriginalHost() → boolean

makeHost(userId), makeManager(userId), revokeManager(userId),
removeUser(userId), changeName(name, userId?), reclaimHost()
```